**Why Claude asks about an email change despite Always allow**

An approval request can still appear before Claude changes email through the Gmail connector, even with the tool permission at **Always allow** or the permission mode at **Auto**, two settings that ordinarily let Claude proceed without asking. The available approval options may also be narrower, because an Owner or Primary Owner can restrict them. Both behaviors belong to the Team and Enterprise plans.